**Questions and answers on relying on the clinical-trial-protocol-skill**

*Can work with the clinical-trial-protocol-skill be spread over several sittings?*
Yes. The skill, found in the anthropics/life-sciences GitHub repository, is designed to save all progress in waypoint files, its stored working data. A user who is interrupted can resume at any time by restarting the skill. The workflow then detects automatically which steps are complete and picks up at the next one.

*Does a completed protocol carry FDA or IRB approval?*
No. The skill's disclaimer says the output is a preliminary clinical study protocol, built on NIH/FDA guidelines and similar trials, and that it is not an official FDA or IRB determination or approval.

*Does it count as advice, or promise an outcome?*
The disclaimer rules out both. The protocol is not medical, legal or regulatory advice, and it does not guarantee regulatory or clinical success.

*Can a team skip the biostatistician or the FDA meeting once it has the draft?*
The disclaimer says the generated protocol substitutes for neither professional biostatistician review nor an FDA Pre-Submission meeting.

*Whom does the skill say to consult, and when?*
It strongly recommends professional consultation with clinical trial experts, biostatisticians and regulatory affairs specialists, before proceeding with clinical study planning.

*What reason does it give?*
In the skill's words, clinical trial protocols are "complex, high-stakes documents requiring expertise across multiple disciplines."